Five seconds is the longest Claude Code holds a session after a startup sign-in, such as a first run or one following `/logout`, while it fetches organization policy with nothing cached. If the fetch runs longer, the developer might use the session before the policy loads and its restrictions apply, and anything needing security approval waits for the developer to approve it. This is the first-launch behavior of server-managed settings. It doesn't cover clients on a Claude apps gateway, and it yields when a saved Team or Enterprise login requires settings before startup.